Before choosing a model for a bike-repair help desk, a developer wants to know whether the fixed 1,500-token instructions are long enough to be reused between requests. Claude prompt caching needs a model-dependent minimum prefix, and shorter prefixes silently don't cache.

- **512 tokens:** Claude Opus 5.6, Opus 5.5, Opus 5, Fable 5, Mythos 5, Fable 5.1, Mythos 5.1, Fable 5.2, Mythos 5.2, Sonnet 5.6, Sonnet 5.5 and Haiku 5.5 (check the prompt caching docs before relying on their values)
- **1024 tokens:** Opus 4.8, Claude Sonnet 5, Sonnet 4.6, Sonnet 4.5, Opus 4.1, Opus 4, Sonnet 4
- **2048 tokens:** Opus 4.7, Mythos Preview, Haiku 3.5
- **4096 tokens:** Opus 4.6, Opus 4.5, Haiku 4.5

At 1,500 tokens, the help desk's prompt clears the first two groups and misses the last two.